**My understanding is that the selling skill in the Folder plugin is for paid files only, so free giveaways are out of scope. Correct?**

That belief is mistaken. The `folder-selling` skill, part of the Folder plugin in the Claude Marketplace, covers both selling and giving away files and folders from Folder. Free downloads and emails appear among its listed topics. The remaining topics are connecting Stripe, what can be sold, prices, previews, changes, and how a product did. Whole folders are in scope as well as single files, and the listing says the skill is for when a person asks to sell or give something away.